**Bringing an existing project into AQUA**

A project that already has code enters the Aqua plugin's workflow by a different route than a new idea does. In place of the Discover, Deploy and Init stages, a single stage 1 surveys the code and takes the project into AQUA (AI-powered Quality & Unified Application Engineering). The aim is for later work to proceed as though AQUA had been the project's builder. In this Claude marketplace plugin, the component responsible is `aqua-adapt`.